**I cover industrials, and a colleague down the hall does healthcare. If we each run `/comps`, what extra metrics should we expect for our sectors?**

The two of you would see different additions. The `/comps` command in anthropics/financial-services has a table of industry-specific metrics for a comparable company analysis. Under Manufacturing, it adds Asset Turnover and CapEx/Revenue, which is capital expenditure relative to revenue. Under Healthcare, it adds R&D/Revenue, which is research and development spending relative to revenue, and Pipeline Value. In both cases these come on top of the standard operating metrics and valuation multiples that the command gathers for any peer group.